**Q: I've created an agent and an environment for Claude managed agents. How do I tie them together into an actual run in Python? Is a name required?**

Create a session. In managed agents on Claude Platform, a session is a single run of an agent inside a certain environment, and it is the unit of work. With the Anthropic Python SDK, pass the agent's ID as `agent` and the environment's ID as `environment_id`:

```python
session = client.beta.sessions.create(
    agent=agent.id,
    environment_id=environment.id,
    title="Count lines demo",
)
```

Here `client` is `anthropic.Anthropic()`, `agent` is what `client.beta.agents.create` returned, and `environment` is what `client.beta.environments.create` returned. The `title` is optional, so you can leave it out. You then use `session.id` to stream and send events.